**Where does `BetaMessageParam` come from, and why would I pick it over `MessageParam` when calling Claude from Rust?**

It is one of the types in `anthropic::types::beta`, and you pick it when your request uses a beta API feature. The Anthropic Rust SDK, itself in beta, keeps beta API features on a separate path. Two things change compared with a regular call: you send through `client.beta().messages().create(params)` instead of `client.messages().create(params)`, and you build the request with the beta types, so `BetaMessageParam` takes the place of `MessageParam`.

```rust
let question = BetaMessageParam::user("Hello, Claude");
let params = MessageCreateParams::builder()
    .model(Model::ClaudeOpus5_6)
    .max_tokens(1024)
    .messages([question])
    .add_beta(AnthropicBeta::ContextManagement2025_06_27)
    .build();
let message = client.beta().messages().create(params).await?;
```

The `add_beta()` line names the particular beta you want.